An operations manager at a wealth management firm is training two new associates and wants to tell them what the update for prospective clients covers, so they can spot a draft with something missing. The firm uses Claude for Financial Advisors, Anthropic's plugin for Claude Cowork, whose prospect-intake skill includes a "What to Expect" template. Below the title and the line with the date and advisor, the template has three numbered sections:

```markdown
## 1. What We Received
## 2. What Happens Next
## 3. Who You'll Hear From, and When
```

The first covers the files and accounts reviewed, the second says that the full proposal is being prepared, and the third gives a point of contact and a timeline. The manager can have the associates check each draft against those three headings, in that order.